The Klue connector for Claude offers six tools for win-loss material, split evenly between transcripts and reports. Its Claude marketplace listing shows a search tool, a list tool and a get tool for each kind:

```
klue-content_search_win_loss_transcripts
klue-content_list_win_loss_transcripts
klue-content_get_win_loss_transcript
klue-content_search_win_loss_reports
klue-content_list_win_loss_reports
klue-content_get_win_loss_report
```

The two get tools have singular names, while the search and list tools have plural ones.